**Building a Claude Code eval suite**

A Claude Code eval suite starts as a collection of 20 to 50 real tasks, gathered by the platform engineer from recent work. Every task comes with its expected or accepted outcome. Each one is then written as an eval, which is the prompt together with the checks that define an acceptable result. Claude Academy's AI-native SDLC playbook lists four kinds of check: tests pass, lint clean, behavior unchanged, and policy followed.